**Walk me through the life of one custom tool call from the client's side, please. Claude Managed Agents, async tools enabled.**

Async tools (beta) let the agent continue working while a call is open, so your client handles each call as its event arrives:

1. An `agent.custom_tool_use` event appears on your open event stream.
2. If its `evaluated_permission` is `ask`, review the call and send `user.tool_confirmation` with your decision.
3. Start the tool only if the call is allowed.
4. Continue reading the stream while the tool runs.
5. Send `user.custom_tool_result` when the tool completes.

For a call that needs confirmation, step 2 must come before step 5. A result sent ahead of its confirmation gets a 400 error.